The `sql-queries` skill in Anthropic's Data Analyst plugin offers Claude two options for division-by-zero errors in SQL: wrap the denominator in `NULLIF(denominator, 0)`, or use dialect-specific safe division. The skill follows the first option in its own funnel analysis pattern, where each conversion percentage divides by a `NULLIF` expression. One line of that query reads:

```sql
ROUND(100.0 * SUM(step_2_start) / NULLIF(SUM(step_1_view), 0), 1) as view_to_start_pct
```